**Open, encode, decode: readying a PNG for Claude**

Raw file bytes aren't what the Claude API expects for an inline image; it expects a base64 string. Python reaches that string by opening the file with `"rb"`, passing the contents through `base64.standard_b64encode`, and finishing with `.decode("utf-8")` so the outcome is text. The `base64` module has to be imported beforehand. The finished string belongs in the `data` field of the image block's base64 source.

```python
import base64

with open("image.png", "rb") as f:
    encoded = base64.standard_b64encode(f.read())
image_data = encoded.decode("utf-8")

block = {"type": "image",
         "source": {"type": "base64", "media_type": "image/png", "data": image_data}}
```